With the data controls API (beta), a customer of Enterprise Frontier Safeguards (EFS) on Google Cloud's Agent Platform names the project's Cloud Storage buckets and, if wanted, its Cloud KMS keys, which are optional. Setting a bucket does not put it into service. EFS leaves the bucket unused until the customer opts the project in, a step explained in the setup guide that the Anthropic account team provides. The API is called on the Claude API, not on Agent Platform.